**Q: If I hit Stop on Claude in a channel thread, do I lose everything it figured out so far? I'm nervous about having to re-explain the whole task.**

You keep the context. Selecting **Stop** on the working indicator at the bottom of a Slack channel thread makes Claude Tag halt partway through its reply, but the session stays, so the thread's context isn't lost. Claude then posts a line naming who stopped it, which the thread can see. To continue, mention `@Claude` in that thread, either to have it pick up again or to give it a different instruction. This applies to channel threads only, because a DM with Claude has no **Stop** button.